`helm upgrade cma-server` on Kubernetes and `docker compose up --build -d cma-server` on Docker Compose do the same job in a database restore of self-hosted Claude Managed Agents. Each starts the old release's server with no sandboxes, which lets you correct the restored records first. Run the Helm command from the old archive's top directory.

```bash
# Kubernetes
helm upgrade cma-server kubernetes/server/chart --namespace cma-server -f cma-server-values.yaml --wait

# Docker Compose
docker compose up --build -d cma-server
```

For an old release earlier than 0.16.0, switch to that release's earlier service and command names, starting with this step.